**Reopening a project that was built last summer**

A freelance developer returns to a wine-pairing app for a restaurant group after months away. The config still names `claude-sonnet-5`, and she wants to know whether this remains the newest Sonnet before quoting new work.

It does not. On Claude Platform, Claude Sonnet 5.6 is the current Sonnet model, and Claude Sonnet 5 is its legacy predecessor. Legacy does not mean switched off: Claude Sonnet 5 is still available, so the app can keep calling it today. Anthropic does recommend that developers consider migrating to Claude Sonnet 5.6.

Her practical step is to read the Claude Sonnet 5.6 migration guide, which has a part on migrating from Claude Sonnet 5 that describes what changes between the two models, and then to scope the upgrade into her quote.